**Q: I'm new to this and noticed the MongoDB cookbook's sandbox hands the same key to the container under two names. Why set `ANTHROPIC_AUTH_TOKEN` as well?**

The second name is there for skills. In the self-hosted sandbox of the MongoDB Atlas cookbook for Claude Managed Agents, the environment key goes into each container as both `ANTHROPIC_ENVIRONMENT_KEY` and `ANTHROPIC_AUTH_TOKEN`. The client in the `ant` CLI that downloads skills resolves only `ANTHROPIC_API_KEY` or `ANTHROPIC_AUTH_TOKEN`, and it does not resolve `ANTHROPIC_ENVIRONMENT_KEY`. If `ANTHROPIC_AUTH_TOKEN` is left out, skills fail to download, and the failure is silent.